`max_retries=0` disables automatic retries in the Anthropic Python SDK. Other values change the retry count, which is 2 by default. The setting can be placed on the client, or limited to one Claude API call through `with_options()`, which leaves the client unmodified:

```python
client = anthropic.Anthropic(max_retries=0)

client.with_options(max_retries=5).messages.create(
    model="claude-opus-5-6",
    max_tokens=1024,
    messages=[{"role": "user", "content": "Hello"}],
)
```